**Q: I'm writing the endpoint that will receive Linear webhooks. What kind of request should I expect, and what will be in the body?**

Expect an HTTP `POST` whose body is JSON. The Linear GraphQL API reference in the `linear-api` skill of Anthropic's claude-tag-plugins repository shows the body with these ten keys:

```
{ action, type, actor, data, updatedFrom, url, createdAt, organizationId, webhookId, webhookTimestamp }
```

Your handler should therefore accept `POST` and parse JSON containing `action`, `type`, `actor`, `data`, `updatedFrom`, `url`, `createdAt`, `organizationId`, `webhookId` and `webhookTimestamp`. Keep the raw bytes of the body as well as the parsed object, because the `Linear-Signature` header on each delivery is computed over the raw body and you need it for verification.